Amélie, a pastry chef, opens a spoken conversation with Claude and starts talking in French, expecting it to notice and follow along. It does not switch, and she concludes that talking aloud with Claude is English-only.

That conclusion is wrong. Claude's voice mode works in many languages beyond English, and support for those non-English languages is in beta. The catch is that Claude does not detect the speaker's language automatically, so simply speaking another language is not the way to change it.

Amélie has two options. She can open the voice mode settings and choose her language before she starts the conversation. Or she can prompt Claude to make the switch, by asking it directly to continue in the language she wants.